Assuming that a second tool call would replace the first, the developer of an astronomy data pipeline planned two separate agents: one for GitHub and one for the platform's own tools. He then started designing a relay between them.

No relay is needed. In the Anthropic Java SDK, `AgentCreateParams.builder()` accepts `.addTool(...)` repeatedly, so a single Claude Managed Agent (beta) can hold the agent toolset and an MCP toolset together. The MCP toolset refers by name to a declared MCP server, an outside tool server.

```java
var agent = client.beta().agents().create(AgentCreateParams.builder()
    .name("GitHub Assistant")
    .model(BetaManagedAgentsModel.of("claude-opus-5-6"))
    .addMcpServer(BetaManagedAgentsUrlMcpServerParams.builder()
        .name("github")
        .url("https://api.githubcopilot.com/mcp/")
        .build())
    .addTool(BetaManagedAgentsAgentToolset20260401Params.builder()
        .defaultConfig(BetaManagedAgentsAgentToolsetDefaultConfigParams.builder()
            .permissionPolicy(BetaManagedAgentsAutoPolicy.builder().build())
            .build())
        .addConfig(BetaManagedAgentsWebFetchToolConfigParams.builder().enabled(false).build())
        .addConfig(BetaManagedAgentsWebSearchToolConfigParams.builder().enabled(false).build())
        .build())
    .addTool(BetaManagedAgentsMcpToolsetParams.builder()
        .mcpServerName("github")
        .build())
    .build());
```

This agent runs on `claude-opus-5-6` with both web tools off. GitHub authentication stays out of the definition and goes in a vault attached to the session.